**Forget** is the control that deletes a saved SSH password in Claude Desktop on Windows. To reach it:

1. Hover over the connection in the environment picker and click its gear icon.
2. If **Edit connection…** appears, click it.
3. Click **Forget**, beside **Password saved**.

On a version before Claude Desktop 18.19841.0, **Forget** can be hidden. The user then removes the connection instead, or updates Claude Desktop if the connection comes from `sshConfigs`.